Priya, a tenant administrator, gets a request from one bureau that is replacing laptops, while other bureaus have no such plans. She wants to know who can allow staff to move their Claude Desktop data, and how narrowly. In Claude for Government, the tenant is the agency's deployment, and it holds organizations. The setting **Export and import between computers** can be scoped at several levels.

As a tenant administrator, Priya can set it for the whole tenant, and she can lock it. An organization owner, such as the bureau's owner, can set it for their own organization. Either role can also set it for a single directory group, which suits a refresh that touches only one team. The setting is off by default.